**Worked example: tuning Claude Code background sessions on a Mac**

A developer uses the native Claude Code installer on macOS, works in tmux, and keeps several background sessions running. She writes four preferences into the `env` block of `~/.claude/settings.json`:

```json
{
  "env": {
    "CLAUDE_CODE_DISABLE_ALTERNATE_SCREEN": "1",
    "CLAUDE_CODE_DISABLE_BG_EXIT_HANDOFF": "1",
    "CLAUDE_CODE_DISABLE_AUTH_REFRESH_LOCK": "1",
    "CLAUDE_CODE_DISABLE_BG_STABLE_PATH": "1"
  }
}
```

The first line gives her the classic main-screen renderer in place of fullscreen rendering. Her conversation lands in native scrollback, so tmux copy mode and `Cmd+f` work normally. The variable wins over the `tui` setting and `CLAUDE_CODE_NO_FLICKER`, and `/tui default` would also have switched renderers. A background session she opens from agent view still appears fullscreen, because those always do.

The second line (v2.1.196 or later) changes what happens when the supervisor stops, restarts, or updates a background session's process. That process's background shell commands now stop, where the default hands them to the session's next process. Pressing `←` or running `/background` still carries in-flight background work over.

The third line (v2.1.286 or later) has each Claude Code process run its own `gcpAuthRefresh` or `awsAuthRefresh` command, with no waiting on another process that is running it.

The fourth line (v2.1.295 or later) launches each background session's host process from the installed binary, not from `~/.local/share/claude/ClaudeCode.app`. She placed it in user settings because it should not be set in the shell; a managed settings file or MDM policy would also suit. The cost is that macOS may repeat permission requests such as folder access, including after each update.